A busy general counsel has a few minutes before a launch meeting and wants to know from the top of a privacy assessment what the feature does and whether it is acceptable. The default Privacy Impact Assessment template in the pia-generation skill, from Anthropic's privacy-legal plugin, keeps the executive summary to two sentences: what this is, and whether it's okay. Its sample wording describes a feature that collects location data, uses consent as lawful basis, and ends with "no blockers identified." Beneath the summary sits the overall rating, which the template leaves for the reviewer to set:

```markdown
**Overall risk:** [Reviewer to set: 🟢 Low / 🟡 Medium / 🟠 High / 🔴 Very high]
```

The choice among Low, Medium, High and Very high therefore belongs to the human reviewer. This default applies only when the team has no captured seed structure.